**Q: I installed a few community legal skills through legal-builder-hub a while ago. Am I right that I have to visit each GitHub registry by hand to find out whether they've changed?**

No, the plugin has a command for that. The legal-builder-hub plugin, in Anthropic's GitHub repository anthropics/claude-for-legal, checks for updates with:

```
/legal-builder-hub:auto-updater
```

It shows which of your installed skills have newer versions in their source registry, meaning the collection of community skills that each one was installed from. The plugin's cold-start-interview skill lists this command under "Check for updates" when it shows a new user what the plugin can do, with the example "See which installed skills have newer versions in their source registry."